`limit` is optional on Get chat messages, the Claude Compliance API endpoint (`GET /v1/compliance/apps/chats/{chat_id}/messages`) that returns a Claude Enterprise chat's messages. Leaving it out returns the full message set in a single response. For very long chats, pass `limit`, `after_id` or `before_id` to page through the messages. The response includes three pagination fields: `has_more`, `first_id` and `last_id`.